After a community legal skill has been installed, a newer version may appear in the registry it came from. Users of the legal-builder-hub plugin (part of anthropics/claude-for-legal) can find out which installed skills are behind their source registry with a single command. That command, offered as the way to check for updates at the end of the plugin's cold-start interview, is `/legal-builder-hub:auto-updater`.